**Q: We use Zocks alongside our CRM. My impression is that `/pre-meeting` treats the CRM as authoritative for the household, not a Zocks meeting extraction. Is that right?**

Yes. According to the `/pre-meeting` skill in the Claude for Financial Advisors plugin, Zocks has no household object, and a household there is "the people who usually meet together." The skill therefore makes the CRM's household record the book of record, the authoritative version, and uses the meeting-intelligence tool only to color it. Claude is told to reconcile what a meeting extraction says against the CRM, rather than treating any single meeting's extraction as authoritative.